While reviewing a territory deck that Claude built, Keisha spots a deal listed in the wrong stage and a total that doesn't match her CRM. Her instinct is to open a new chat and start the whole deck over.

She doesn't need to. When something in a deck from Claude is wrong, say so in the same chat where the deck was built and ask Claude to correct it. A message such as "The Northfell deal is in the wrong stage; please correct the deck" is enough to begin.

One thing stays with Keisha however good the slides look. Any price or commitment she gives a customer is her own decision, so a figure appearing in Claude's output doesn't settle what she offers or promises.